ZDR authorization, meaning Anthropic's approval for an organization to use a model with zero data retention, is the exception to the retention requirement on Claude Opus 5.6. Without it, Claude Opus 5.6 needs 30-day retention as the Fable 5/5.1/5.2 and Mythos 5/5.1/5.2 models do, and otherwise returns `400 invalid_request_error`: "In order to access this model, your organization or workspace must have data retention enabled." Cloud platform users may have to turn 30-day retention on. Neither Claude Sonnet 5.6 nor Claude Opus 5.5 has this requirement.